**Q: Any coding conventions for actions and components in the email agent demo's UI State system? Naming, errors, debugging?**

There is one recommendation for each in the email agent demo (anthropics/claude-agent-sdk-demos, TypeScript). Give components descriptive, unique IDs; the built-in Task Board is registered as `task_board`. Always wrap state operations, the `context.uiState.get` and `context.uiState.set` calls, in try-catch. For debugging, use `context.log()`.

Inside an action handler, where `context` is the `ActionContext` argument, the error handling can look like this:

```typescript
try {
  await context.uiState.set(stateId, newState);
  return { success: true, message: 'State saved' };
} catch (error) {
  return { success: false, message: 'Could not save state' };
}
```

The component ID you choose is the key in `ComponentRegistry.ts` and the `componentId` that actions return.